**4.3 seconds saved with no lost decisions**

A four-claim conversation on Opus 5.5 finished 4.3 seconds sooner, 13.0s instead of 17.3s, when effort was matched to difficulty. The three routine claims dropped from 12.6s to 9.3s at low effort, and the hard fourth claim still ran at high. Accuracy was 20/20 whether effort stayed high or changed. These figures come from the Claude Cookbook's latency test of November 2, 2026, and latency varies with service conditions. The technique was the Claude API's per-message effort form, a beta in which an appended system message sets the new level.